For a town-hall tool, a developer named Gareth needs three buttons in his Windows Zoom app: silence me, let me speak again, and silence the whole room.

The Zoom plugin's architecture guide for the Zoom Windows Meeting SDK covers all three with `audioCtrl`, an `IMeetingAudioController` pointer:

```cpp
// Mute yourself (userId = 0 or your own user ID)
audioCtrl->MuteAudio(0, true);

// Unmute yourself
audioCtrl->UnMuteAudio(0);

// Mute all participants (host only, userId = 0 for all)
audioCtrl->MuteAudio(0, false);  // false = don't allow self-unmute
```

According to the guide, muting the local user takes userId 0 or one's own user ID. Muting everyone is host only; in that call the guide treats userId 0 as all participants, and `false` for the `allowUnmuteBySelf` parameter means they may not unmute themselves. As written, the self-mute and mute-all calls differ only in that second argument.